A fresh server install for an invoice-matching tool is up, and sessions run. The developer then tries to register an accounting API key that the agent's scripts should use without ever seeing the real value. The server won't accept it, and he wonders which piece he is missing.

The missing piece is the egress gateway of self-hosted Claude Managed Agents. The kind of key he wants is an environment variable credential, where the sandbox holds a placeholder and the gateway puts the real value into requests. The server accepts these credentials only with the gateway on, and the gateway is off by default.

The gateway is a proxy named `cma-egress` that comes in the release archive and stands between sandboxes and the internet. On Docker Compose he turns it on by loading `docker-compose.egress.yml`. On Kubernetes, the server side starts with `egressGateway.enabled: true` in `cma-server-values.yaml`.